`previous_message_id` lookup in cache diagnostics works only for a limited time. The Claude Messages API stores a fingerprint, a set of hashes and token-count estimates, for each request that includes the `diagnostics` object, and it retrieves that fingerprint when a later request names the response `id`. Fingerprints expire after a short period. For that reason, diagnostic comparisons belong between closely spaced requests. When too much time has passed, the typical result is `previous_message_not_found`, which is not evidence that the request changed.